Wei wants his own code to decide when a deployment agent may run a shell command outside its sandbox. In the Python Agent SDK, he writes a `can_use_tool` handler that checks for the model's `dangerouslyDisableSandbox` request:

```python
import asyncio
from claude_agent_sdk import (
    query,
    ClaudeAgentOptions,
    PermissionResultAllow,
    PermissionResultDeny,
    ToolPermissionContext,
)


def is_command_authorized(command: str | None) -> bool:
    return False  # Replace with your own authorization logic


async def can_use_tool(
    tool: str, input: dict, context: ToolPermissionContext
) -> PermissionResultAllow | PermissionResultDeny:
    if tool == "Bash" and input.get("dangerouslyDisableSandbox"):
        if is_command_authorized(input.get("command")):
            return PermissionResultAllow()
        return PermissionResultDeny(
            message="Command not authorized for unsandboxed execution"
        )
    return PermissionResultAllow()


async def prompt_stream():
    yield {
        "type": "user",
        "message": {"role": "user", "content": "Deploy my application"},
    }


async def main():
    async for message in query(
        prompt=prompt_stream(),
        options=ClaudeAgentOptions(
            sandbox={"enabled": True, "allowUnsandboxedCommands": True},
            permission_mode="default",
            can_use_tool=can_use_tool,
        ),
    ):
        print(message)


asyncio.run(main())
```

The prompt is an async generator, which streams input. Approved commands get full system access, so the authorization logic needs care. The handler sees only requests that reach it, not those an allow rule such as `Bash(curl *)` already approved. SDK versions before 0.2.140 also need a `PreToolUse` hook that returns `{"continue_": True}`.